**Reading "3 of 13 tools available"**

Tomás, a data engineer, starts a Claude Code cloud session and sees `3 of 13 tools available` beside the MCP server for his data warehouse. MCP, the Model Context Protocol, is the open standard that connects Claude Code to external tools. He wonders whether the number is cosmetic.

It is not. In a cloud session, that count means Claude can't use the other 10 tools. Causes to check include, among others:

- A deny rule in the repository's `.claude/settings.json` names the tool or its whole server.
- The tool's full name is over 128 characters.
- The server lists the tool only for its own interface and not for Claude.

The list isn't exhaustive, so Tomás should treat these three as his first checks and keep looking if none of them explains the missing 10.